**I've built a few retrieval pipelines. What does the Python function that has Claude reorder the results look like?**

The Claude Academy course on Claude with Google Cloud's Vertex AI gives this basic structure for a re-ranker function:

```python
def reranker_fn(docs, query_text, k):
    joined_docs = "\n".join([
        f"""
<document>
<document_id>{doc["id"]}</document_id>
<document_content>{doc["content"]}</document_content>
</document>
"""
        for doc in docs
    ])
    # Build prompt with user question and documents
    # Send to Claude with JSON response format
    # Parse and return reordered document IDs
```

It takes the candidate documents, the user's question, and k, the number of documents to select. Each document is wrapped in `<document>` tags holding its id and content, and the wrapped documents are joined with newlines. The comments mark the remaining work: build the prompt, send it to Claude with a JSON response format, then parse and return the reordered document IDs.